Every follow-up question Tomás sends to his data-pipeline agent starts from zero. The agent rereads the same config files, repeats an analysis it finished an hour ago, and sometimes reaches a different decision than before.

Returning to the earlier session in the Claude Agent SDK fixes this. A session is the saved conversation history of an agent run, and an agent that returns to one has its full prior context: the files it has read, the analysis it has done and the decisions it has made. That supports three things Tomás might want. He can ask a follow-up question, pick up again after an interruption, or branch off to test another approach. The continue and resume options on `query()` add to an existing session, and the fork option starts a branch from a copy of its history.